**`inactive` and `subtle` theme tokens in Claude Code**

`inactive` is the Claude Code custom theme token for secondary text, which includes hints, timestamps and disabled items. `subtle` is a separate token that covers faint borders, dividers and symbols. The split means that secondary text and faint interface lines can take different colors. Both are set under `overrides` in a theme's JSON file in `~/.claude/themes/`:

```json
{
  "base": "dark",
  "overrides": {
    "inactive": "#9ca3af",
    "subtle": "#4b5563"
  }
}
```